A platform administrator named Erik moves his team's Claude Code traffic to a Microsoft Foundry deployment hosted on Azure. Afterward, developers notice that every connected integration's definitions load at the start of a session instead of on demand. Erik sets `ENABLE_TOOL_SEARCH`, and nothing changes.

The on-demand behavior they were used to is MCP tool search, which defers tool definitions from Model Context Protocol (MCP) servers until Claude needs them. Tool search isn't supported on Microsoft Foundry deployments hosted on Azure, which reject it server-side. Claude Code detects the rejection and loads MCP tools upfront for that deployment instead.

`ENABLE_TOOL_SEARCH` can't override this, because the rejection comes from the deployment itself. Erik's developers keep their MCP tools, but with the definitions loaded upfront, the context window budget is the practical limit on how many tools they connect.